`sandbox.enabled` set to `true` does not guarantee that Claude Code sandboxes Bash commands, because the sandbox also has to start. On Linux and WSL2 it depends on `bubblewrap` and `socat`. If it can't start, Claude Code runs commands unsandboxed, unless `sandbox.failIfUnavailable` is set as well:

```json
{
  "sandbox": {
    "enabled": true,
    "failIfUnavailable": true
  }
}
```

In an Anthropic-hosted environment, Claude Code can still start and run commands unsandboxed with that key on.